**Q: Why did n8n pick Claude over other models for its chat-based workflow builder?**

Instruction following decided it. n8n's AI Workflow Builder assembles workflows through function calls, so the model has to use its tools as intended. When the n8n team evaluated multiple models, Claude performed best at precise instruction following, according to the Claude customer case study on n8n. Other models either over-relied on function calls or ignored them entirely. Claude sat in what the team called a "sweet spot," consistently following instructions while using tools properly. The case study does not say which Claude version was evaluated, though it notes that n8n's prompts later became heavily tailored to Claude Sonnet 4.5.